**Q: I'm new here and came across `anthropic_beta_claude_tag_bundle` in the Anthropic Terraform provider. What is a "Bundle" supposed to be, exactly? Some kind of package of prompts?**

It is about access more than prompts. The documentation for that data source in the Anthropic Terraform provider describes a Bundle as a named set of access that Claude can use in a Slack channel or a Slack workspace. Five kinds of access make up the set: connectors, Plugins, repositories, credentials, and domains. A Bundle can also carry instructions for Claude, but the definition itself centers on what Claude is able to use in Slack, grouped under one name. The `anthropic_beta_claude_tag_bundle` data source reads one such Bundle by its identifier.